The EFS bucket, your customer-owned storage for Enterprise Frontier Safeguards (in beta), is not a place for general writes or edits. Your team may write its response files there, and only if the bucket receives Safety Cases, which people at your organization review. Don't write anything else to the bucket, and leave the rest of its contents as they are.